The Code with Claude Code of Conduct tells attendees of the 2026 conference who experience or witness a life-threatening emergency to contact local authorities immediately. It gives a number for each host city. In San Francisco, United States, the number is 911. In London, United Kingdom, it is 999. In Tokyo, Japan, there are two numbers: 110 for police and 119 for ambulance and fire.